`ANTHROPIC_LOG` is the environment variable that enables logging in the Anthropic Python SDK. It can be set to `debug` or `info`. With `info`, the SDK writes one log line per request. The SDK does its logging through `logging`, the module in Python's standard library. This shell command selects the `debug` level:

```bash
export ANTHROPIC_LOG=debug
```